A finance dashboard that charts each person's Claude usage and cost over time needs reporting data, bucketed by time and split by user. For that job, call the Analytics APIs or the Usage and Cost Analytics API. If the goal is instead to change what a Claude Enterprise member is allowed to spend, look up the limit that currently applies to them, or decide on their request for a higher one, the matching tool is the Spend Limits API, which only Claude Enterprise organizations can use.